Arjun looks after the internal tools at a recruiting agency. One small service listens for the phone system's notice that a call record was deleted and then removes the matching row from a spreadsheet. He has come across three different names for that notice and cannot tell how they relate.

They are three stages of one Zoom Phone webhook event, a webhook being a notification sent to an application when something happens. The webhook migration map in the phone skill of the Zoom plugin, a partner-built Claude plugin in the anthropics/knowledge-work-plugins repository, shows each event's name changing in two steps, from `call_log` to `call_history` to `call_element`:

```
phone.call_log_deleted -> phone.call_history_deleted -> phone.call_element_deleted
```

The `call_log` name is the starting point and the `call_element` name ends the chain. The plugin's notes date full deprecation of the legacy Call Log webhooks (v1) at May 2026.